**Rust: stream a Claude request but end with one `Message`?**

*Using `client.messages().create()` today. Need the streaming version plus whatever merges the events.*

The Anthropic Rust SDK has two methods for this. `.create_stream()` opens the Messages API stream and keeps the HTTP connection alive with server-sent events. `.accumulate()` is the helper that collects all the stream's events into a complete `Message`.

That `Message` is identical to the one `client.messages().create()` returns, so there's no need to process individual events if you don't want text as it arrives. The combination is especially useful when `max_tokens` is large, because the SDK requires streaming for such requests in order to avoid HTTP timeouts.